**Q: I've gone through the API keys page in the Claude Console twice and see no option for an admin key. Was it removed?**

No, you're on the page for the other kind of key. The **API keys** page lists Developer API keys, the ones that call Claude through APIs like Messages. The Claude Console labels those simply "API key", without the word "Developer", which makes the page look as though it covers everything.

Console Admin API keys, which manage and report on the organization, are created on a separate Admin keys page at `platform.claude.com/keys/admin-keys`. Creating one there requires the admin role in a Claude Console organization, and an individual Console account can't create one.